With one sprint available, the lead of an event-planning assistant on Claude Mythos 5.2 must decide which history edits to tackle. Each edit breaks preserved thinking, the Claude API check that invalidates a `thinking` block when the system prompt, tools or messages before it have changed.

The preserved-thinking migration workflow sorts causes into severity tiers 0 to 4: fine, accidental, fixable, recurring and stop. Tiers 0-2 are one-time fixes, and the harness (the code that builds each request) stops breaking once they are applied. Her timestamped system prompt (tier 1) and her injected-then-stripped reminder (tier 2) belong there.

Tiers 3-4 keep costing, because they recur on every conversation that reaches them. Her rolling truncation (tier 3) is such a cause, so she measures it before deciding what to do. A tier describes the cause itself, and every cause gets one before work is planned.